The NumbersGame Ramp plugin for Claude reports exact spend totals from a client's Ramp business. An accounting firm can have those totals broken down by department, merchant, person, GL (general ledger) account or month. According to the plugin's Claude marketplace listing, the totals never mix currencies. The listing presents this ability under the sample question "Where did the money go?"